A golf-course software vendor's developer has cluster access and wants to cancel the old signing authority right away, now that a newer deployment also carries Claude's tee-time requests.

Revocation belongs to someone else and to a particular moment. While changing an MCP tunnel's certificate option in Claude Enterprise, the first install's certificate authority (CA) is revoked by an Owner (Owner or Primary Owner) as part of removing that install. This holds for early removal and for the usual removal after the second install passes the setup page's tool call test.

There is also a condition: the Owner revokes the CA only if nothing else uses it, since revoking a CA in use makes requests fail. The developer checks for other installs on that CA and for added Docker Compose hosts, which keep using the first install's CA until they are removed or moved.